Administrators of Yusuf's agent platform type tool names into a settings form to block certain actions. Typos slip through, so he keeps a hand-written list of valid names and updates it whenever he remembers.

The TypeScript Agent SDK exports two constants for checking tool names that your application's users enter: `BUILTIN_TOOL_NAMES`, which lists names of Claude Code's built-in tools, and `LEGACY_TOOL_NAME_ALIASES`, which maps earlier names to current ones. Both spell each name the way you write it in permission rules, hook matchers, and the `tools` and `disallowedTools` options. They require Agent SDK v0.3.301 or later and are alpha. Yusuf can import them from `@anthropic-ai/claude-agent-sdk` or from `@anthropic-ai/claude-agent-sdk/core`:

```typescript
import {
  BUILTIN_TOOL_NAMES,
  LEGACY_TOOL_NAME_ALIASES,
} from "@anthropic-ai/claude-agent-sdk/core";
```

A name found in neither constant can still be valid, since `BUILTIN_TOOL_NAMES` leaves out MCP tools and some built-in tools.